To tell the Claude API which federation rule to enable and for which workspace, a caller puts the two IDs in different places. The rule's ID goes into the URL as `federation_rule_id`, while the workspace's tagged ID, such as `wrkspc_01AbCdEfGhJkLmNpQrStUvWx`, goes into the JSON body as the string `workspace_id`. Sending `anthropic-version` as a header is allowed but not required. These are the inputs of Add Federation Rule Workspace, `POST /v1/organizations/federation_rules/{federation_rule_id}/workspaces`.